The director of a regional food bank is drafting a three-year plan for how staff might use AI. She has found usage figures from Anthropic and asks how long she can treat them as settled.

Anthropic itself framed them as provisional. It called its May 2026 study of Claude Cowork "just a single snapshot," noting that Cowork was still new and its uses were evolving quickly. The stated goal was to give a reference point to people figuring out how to integrate AI products into their daily work, and to show where use is most concentrated. Anthropic said it planned to continue publishing data as usage grows and shifts, and to report on what changes over time. She can use the figures, which cover May 11–31, 2026, as a dated starting point and watch for later releases.